Session threads and the primary thread give two levels of detail in a Claude Managed Agents (beta) multiagent session. An agent's own session thread is where you examine what that agent is doing. The primary thread, which is the session-level stream at `/v1/sessions/{session_id}/events/stream`, condenses activity from all threads. It omits the full activity of subagents and shows the start and end of their work, along with blocking events such as tool permission requests.